**Tracking liveness on an RTMS WebSocket with ping and pong**

To learn whether its WebSocket is still responsive, the bot in the Zoom plugin's Real-Time Media Streams (RTMS) example, found in anthropics/knowledge-work-plugins, sends pings and records when the answers come back. A `ws.ping()` goes out at intervals of `config.keepalive_interval_ms`, and it is skipped unless `ws.readyState === WebSocket.OPEN`. The time of the latest answer is stored like this:

```javascript
ws.on('pong', () => {
    lastPongReceived = Date.now();
    console.log('[KEEPALIVE] Pong received');
});
```

Both behaviors are installed by `setupKeepAlive(ws)`.